**Record a workflow: the four steps**

Record a workflow is the Claude in Chrome feature in which a user performs a browser task and Claude learns to repeat it. It suits repetitive tasks that follow the same pattern each time, and it works only in the extension's classic side panel, which some Enterprise organizations still have. The procedure:

1. Click the record icon in the extension panel.
2. Perform the steps Claude should learn.
3. Stop recording when finished.
4. Save the workflow as a shortcut for future use.